**Can I see how many tokens each Managed Agents session on Amazon Bedrock has used without opening them one by one? And is that just the last turn?**

The list gives you running totals, not the last turn. Each session returned by the beta List Sessions endpoint (`GET /anthropic/v1/sessions`) has a `usage` field with cumulative token usage. In a list it contains only `input_tokens`, the total consumed across all turns, and `output_tokens`, the total generated across all turns:

```json
"usage": {
  "input_tokens": 0,
  "output_tokens": 0
}
```

The whole `usage` field can be null, and both counts are optional, so check that they are present before adding them up.